**Q: Tired of typing `--plugin-dir` several times. Is there an env var for Claude Code? I tried `./my-plugin` somewhere and it got ignored.**

Use `CLAUDE_CODE_PLUGIN_DIRS`, available in Claude Code v2.1.280 or later. It lists plugin directories to load for the session, and each one loads the way a `--plugin-dir` flag would load it. Separate multiple paths with `:` on Unix or `;` on Windows.

```bash
export CLAUDE_CODE_PLUGIN_DIRS="/opt/plugins/lint:~/dev/my-plugin"
claude
```

A path such as `./my-plugin` won't work in this variable, because Claude Code skips relative paths. Every entry must be an absolute path or start with `~`, as both entries in the example do.